# Worked example: a `claude -p` script under console tool rules

A developer runs a script that calls Claude Code with `claude -p`, with nobody present to answer prompts. The session uses the developer's sign-in to the organization. The administrator has made these choices in the Enterprise Admin Console, under **Organization settings > Desktop 3P**:

- **Built-in tool policy** has one `ask` entry and one `allow` entry.
- **Disabled built-in tools** lists one tool.
- **Disable bypass permissions mode** is set, and **Allow Auto mode** is off.
- **Allow local MCP servers** is off.

**The `ask` entry.** Claude Code 2.1.339 or later asks the developer before a call that matches an `ask` entry. In `claude -p` nobody can answer, so Claude Code refuses the call.

**The `allow` entry.** It changes nothing, because `allow` entries in **Built-in tool policy** have no effect in the terminal.

**The disabled tool.** Claude can't use it. One version caveat applies: if the tool is a web tool set to **Code only**, Claude Code 2.1.358 and earlier don't remove it.

**Switching permission mode.** Claude Code refuses bypass permissions mode because of the first switch, and Auto mode is unavailable because **Allow Auto mode** is off.

**The project's local MCP server.** The project adds a stdio server, and Claude Code 2.1.335 or later doesn't start it. In sessions that use the developer's sign-in to the organization, the **Allow local MCP servers** switch applies to `claude -p` scripts. It applies in VS Code and in Agent SDK apps under the same condition, so moving the job to either one gives the same result for that server.